`AnthropicRateLimitException`, the 429 class in the Claude C# SDK, also catches its subclass `Anthropic.Models.AnthropicEnforcedSpendLimitReachedException`, which represents the monthly spend-cap error code. The narrower clause goes first (`SendRequest` is your own method):

```csharp
try { SendRequest(); }
catch (Anthropic.Models.AnthropicEnforcedSpendLimitReachedException) { /* spend cap */ }
catch (AnthropicRateLimitException) { /* any other 429 */ }
```

The Python and TypeScript SDKs follow the same rule: handle `anthropic.EnforcedSpendLimitReachedError` or `Anthropic.EnforcedSpendLimitReachedError` ahead of `RateLimitError`.